The first item in a Claude response is not necessarily the answer. If the response includes thinking, that comes earlier in `response.Content` and the text follows, so C# code should test every block's type instead of assuming a position. With the Anthropic C# SDK, one pass handles both kinds:

```csharp
foreach (var block in response.Content)
{
    if (block.TryPickThinking(out ThinkingBlock? t))
        Console.WriteLine($"Reasoning: {t.Thinking}");
    else if (block.TryPickText(out TextBlock? text))
        Console.WriteLine($"Answer: {text.Text}");
}
```

`t.Thinking` comes from a `ThinkingBlock`, and `text.Text` comes from the `TextBlock` that follows.